A dairy cooperative signs staff in with Microsoft Entra ID, and its developer assumes that a config written for another identity provider will carry over to the milk-collection planning agents. On a self-hosted Claude Managed Agents server, Entra ID differs in two ways, and both settings belong in the issuer entry under `auth.issuers`:

```yaml
subject_claim: oid
groups_claim: roles
```

The first line concerns who the person is. Entra ID gives someone a different `sub` in each client application, so the default would record one planner as several creators. `subject_claim: oid` handles that.

The second line concerns groups. Entra ID drops the `groups` claim for people who belong to many groups. After app roles are assigned to people in Entra ID, `groups_claim: roles` makes the server read them in place of groups. Emitting only the application's assigned groups is the alternative.